**Adding a new tool to an outreach workflow**

An owner may want outreach to run through software that has no listed or active connection. In that case Claude proposes `build-connector`, which looks in the connector directory before turning to Zapier and avoids building by hand against a raw API. The added tool is optional and gains no exemption from the existing approval gates. This route for extra integrations is set out in the outreach-composer skill of Anthropic's small-business plugin.